`/ip-legal:takedown --counter`, a mode of the takedown skill in the ip-legal plugin of Anthropic's claude-for-legal repository, drafts a DMCA §512(g)(3) counter-notice. It first confirms the predicate, a set of four conditions: the content was taken down in response to a §512 notice, there is a good-faith belief of mistake or misidentification, the user is ready for the federal-jurisdiction admission, and an attorney is in the loop. It then drafts, runs a loud gate covering that admission and the perjury statement, and writes the output.